SCP stands for service control policy, and it is the form in which the Deny policy for long-term Amazon Bedrock bearer tokens is attached to a member account in AWS Organizations. These tokens are the Amazon Bedrock API keys that can call Claude without signed requests. Attached as an SCP, the policy blocks the long-term tokens of every IAM user in that account, and users created afterward are included. It prevents use of the tokens, while generating them remains a matter for other policies.